No error appears, Claude has been replying normally, and yet the session stops moving at a `bash` call. In self-hosted Claude Managed Agents this pattern suggests that nothing is polling the session's environment to run the call. The missing piece is a worker, the process that runs such tools, and the session continues when one handles the waiting call. If a worker is polling, check whether the session's memory stores mounted, because a failed mount also causes a stall.